Last sprint, the team behind a tax-season bookkeeping agent on Claude Haiku 5.5 merged three fixes at once to stop Claude's earlier reasoning from being discarded. The situation improved a little, and nobody can say which fix helped. They now have an eval for the project.

With an eval in place, repairing preserved-thinking breaks can run as a hill-climb. Preserved thinking is the Claude API check under which edits to earlier turns cause later `thinking` blocks to be dropped (`drop_block`) or the request to fail (`error`). The hill-climb's metric is the drop count. Each round makes one change, measures it, and then keeps or reverts it. The team might stop stripping a per-turn reminder in the first round and stop trimming old tool results in the second. The `hillclimb` subcommand of `/claude-api` provides this loop, so each fix gets its own measured result.